Offering classification is what a Claude Platform company does when its end users, the people outside the company who use its product or service, can't direct or prompt the model. The company classifies each offering in the product. Classifying doesn't lift any terms by itself. The Platform Zero Data Retention terms become unnecessary for those offerings if the Anthropic account team confirms that the company has only non-promptable offerings.